**Q: SlidesGPT on Claude can export to Google Slides and PDF too, not only PowerPoint, correct?**

Correct, according to the SlidesGPT listing in the Claude marketplace. The plugin's tagline mentions only PowerPoint, but its list of features goes further and says that you can "export and download as PowerPoint, Google Slides, PDF, and more." That gives three named formats for a presentation made with SlidesGPT: PowerPoint, Google Slides and PDF. The closing words "and more" in the listing come without any further formats spelled out by name.